Up to 30 fps, at 90p, 180p, 360p, 720p or 1080p: those are the limits that the Zoom plugin's Send Raw Video example states for custom video sent with the Zoom Video SDK on Windows. RGB frames do not meet its requirements, because the color space has to be YUV. An application holding RGB images therefore converts them first, and the layout it must produce is the planar format called YUV420, also known as I420.